# Migration memo: switching tool execution to our own infrastructure

**Subject:** replacing the `"cloud"` environment used by our Claude Managed Agents sessions

**Background.** An environment's `config.type` takes one of two values. With `"cloud"`, the session's container runs on Anthropic's infrastructure, which is our current setup. With `"self_hosted"`, tool execution moves to infrastructure we operate. We want the tools to run next to our build machines, so new sessions will use a `"self_hosted"` environment.

**The old environment.** One proposal was to archive it on cutover day. After archiving, sessions that already exist would continue, but no new session could reference that environment again. The same rule applies to an archived agent. Since Managed Agents has no unarchive call, we would lose the option of sending new sessions back to it if the migration went badly.

**The shared memory store.** Another proposal was to archive the store that both old and new sessions write notes to, and begin with a fresh one. Archiving a memory store blocks writes to it permanently. New sessions cannot reference it, and sessions still in flight keep running while their writes no longer reach the store. Notes from the last cloud sessions would not be saved there.

**Plan.**

1. Create the `"self_hosted"` environment and direct new sessions to it.
2. Leave the `"cloud"` environment and the memory store untouched, and let running sessions finish.
3. Keep `.archive()` out of the cutover scripts. A production environment or memory store is archived or deleted only on an explicit request.